**Chats and their files in Anthropic's Compliance API**

The Apps section of Anthropic's Compliance API places all of its endpoints under one path prefix, `/v1/compliance/apps`. Beneath that prefix sit chats, chat files, Claude-generated files, projects, project documents, artifacts, local and remote sessions, and Code Artifacts. The chat endpoints move from broad to narrow: first a list of chats, then the messages of one chat, then individual files.

The broadest call is `GET /v1/compliance/apps/chats`. It returns chat metadata and supports filtering for targeted compliance review. Results arrive chronologically, in ascending time, sorted by the `order_by` key. When two chats tie on that key, their id decides the order.

One level down, `GET /v1/compliance/apps/chats/{claude_chat_id}/messages` retrieves a specific chat's message history along with its file metadata.

Files then divide into two kinds, each with its own identifier. A file referenced in chat messages is addressed by `claude_file_id` and has three operations:

```
GET    /v1/compliance/apps/chats/files/{claude_file_id}
GET    /v1/compliance/apps/chats/files/{claude_file_id}/content
DELETE /v1/compliance/apps/chats/files/{claude_file_id}
```

The first returns metadata without downloading the file, and the second, its `/content` sibling, downloads the binary content. The third permanently deletes the file, a destructive operation that cannot be undone.

A Claude-generated file is one that the assistant created via tool use, and it is addressed by `claude_gen_file_id`:

```
GET /v1/compliance/apps/chats/generated-files/{claude_gen_file_id}
GET /v1/compliance/apps/chats/generated-files/{claude_gen_file_id}/content
```

These two paths follow the same split: the shorter one returns metadata, and the one ending in `/content` downloads the binary content.